The owner of a small janitorial company wants to clean federal buildings near his city. He needs one main place to look for U.S. government contracts and a way to narrow the results.

The grant-rfp-writer skill in Anthropic's Small Business plugin points to SAM.gov. Its reference file `opportunity_sources.md` describes SAM.gov as the central federal contract opportunity system and lists five ways to search it: NAICS, set-aside type, agency, place of performance, and posting date. The skill uses NAICS to ask whether a notice is the work the organization does, while place of performance covers geography, which lets the owner stay near his city.

Of those five, the file says set-aside filters are the highest-value ones for a small business. For the janitorial owner, that means paying particular attention to set-aside type, such as a small-business set-aside, when he searches.